The intended use of async tools on the Claude Messages API is custom tools whose work lasts minutes: a test run, a build, or a job on another system. Your application answers such a call immediately and supplies the result afterward. The deferral has a price, since a result sent later usually takes one more request and one more response. A tool that finishes in seconds is therefore simpler to answer with an ordinary tool result. The feature works on select models, including Claude Opus 5.5.